Kenji writes the backend for an online bookshop and would like every pull request checked for common web security holes, with findings ranked so that he knows what to fix first.

The Claude Code Action documentation gives a custom prompt template for this. A template is a `prompt` whose GitHub context variables are filled in at run time, here the PR number and the repository name. The example asks Claude to focus on SQL injection risks, XSS vulnerabilities, authentication bypasses and exposed secrets or credentials, and to rate each issue Critical, High, Medium or Low.

```yaml
- uses: anthropics/claude-code-action@v1
  with:
    prompt: |
      Analyze PR #${{ github.event.pull_request.number }} in ${{ github.repository }} for security vulnerabilities.

      Focus on:
      - SQL injection risks
      - XSS vulnerabilities
      - Authentication bypasses
      - Exposed secrets or credentials

      Provide severity ratings (Critical/High/Medium/Low) for any issues found.
    anthropic_api_key: ${{ secrets.ANTHROPIC_API_KEY }}
```

Since a `prompt` is present, the step runs without an @claude mention.